**Building a three-statement model from SEC filings: an overview**

Anthropic's GitHub repository anthropics/financial-services contains a model-builder agent plugin, and within it a skill called 3-statement-model. One of the skill's files, `references/sec-filings.md`, titled the SEC Filings Data Extraction Reference, explains how to fill a model template with a public company's financials taken directly from its 10-K and 10-Q filings. The reference has a narrow trigger. It applies only when a template specifically requires data from SEC filings. A template that supplies its data directly, or that draws on other data sources, does not need it.

The work proceeds in six steps:

1. Locate the filing.
2. Identify the filing currency.
3. Navigate to the financial statements.
4. Map filing line items to model line items.
5. Extract supporting detail from the notes.
6. Meet the historical data requirements.

Step 3 depends on the filing type. A 10-K carries its financial statements in Item 8, while a 10-Q carries them in Item 1. In either case four parts are extracted: the Consolidated Statements of Operations, which is the income statement, the Consolidated Balance Sheets, the Consolidated Statements of Cash Flows, and the Notes to Financial Statements, which supply schedule details.

Step 6 sets a floor of 3 years of history for the income statement, the cash flow statement and the balance sheet. A single 10-K does not meet that floor, because it provides 3 years of income statement and cash flow data but just 2 years of balance sheet. The prior year's 10-K supplies the third balance sheet. When the model needs quarterly granularity, 10-Qs fill it in.